The Get RBAC Group Claude Code Managed Settings endpoint, in the Claude API's beta Claude Code Managed Settings API for Claude Enterprise organizations only, has three error codes of its own in addition to the general HTTP errors. Each one appears as the value of `error.details.error_code` in the response body:

- `cmek_feature_unsupported`, with HTTP status 400
- `cmek_key_disabled`, with HTTP status 400
- `rbac_group_managed_settings_not_found`, with HTTP status 404